The **Requested scopes** field takes scope names separated by spaces, as in `openid docs:read docs:write offline_access`. It belongs to **Tunnel OAuth configuration**, an OAuth setting on MCP tunnel connectors in Claude Enterprise. Add `offline_access` whenever the authorization server's metadata lists it, which keeps members connected. Dynamic client registration narrows the choice to scopes that Claude registers: those named in the MCP server's `401` response or, when that response names none, those under `scopes_supported` in the server's protected-resource document. For any scope outside that set, use your own OAuth client.